"Claude for Business Development Representatives", an Anthropic webinar, covers getting started: how to set up Claude Cowork with the connectors and skills that business development workflows need. It also builds two workflows live. The first drafts inbox replies automatically. The second is an overnight account sweep that pulls warm signals, such as hiring intent and funding news, across every account.